An online shop needs 600 product listings checked and recategorized. Diego's Python agent handles them one after another with client-side database tools, but by listing 200 the history is crammed with lookup results for products that are already finished.

SDK-based automatic context compaction is built for this pattern. The November 24, 2025 Claude Cookbook tutorial calls it ideal for sequential processing, where items are handled in turn, and for batch operations over hundreds of independent items. Since listing 201 does not depend on the raw tool output for listing 14, a summary of progress is enough.

Diego sets the `compaction_control` parameter on the tool runner (Anthropic SDK 0.74.1 or later, Python 3.11 or higher). When usage passes his threshold, the SDK requests a summary, clears the history and resumes from it. On Opus 4.6, server-side compaction is recommended instead.